# How to recover a Slack channel's ID with the Claude Tag API

The Claude Tag API lets your own systems set up Slack channels for Claude and change their settings. It is in beta and available to organizations on a Claude Enterprise plan. When a channel is set up, the API gives it an `id` that starts with `slch_`, and later requests for that channel use it. If you never stored that value, Slack's own IDs will get it back.

**1. Collect the Slack IDs.** Open Slack in a browser and read the address, for example `https://app.slack.com/client/T01ABCD2EFG/C05HJKL6MNP`. The first ID is the workspace and the second is the channel. A first ID that begins with `E` means you should reopen Slack at the workspace's own URL to get the one that begins with `T`.

**2. Query with both IDs.**

```bash
curl \
  "https://api.anthropic.com/v1/organizations/claude_tag/slack_channels?slack_workspace_id=T01ABCD2EFG&slack_channel_id=C05HJKL6MNP" \
  -H "x-api-key: $ANTHROPIC_API_KEY" \
  -H "anthropic-version: 2026-10-21" \
  -H "anthropic-beta: experimental-claude-tag-2026-10-21"
```

**3. Read `data`.** The matching channel appears there. An empty `data` tells you that the channel hasn't been set up.

**4. Widen the search if needed.** Drop `slack_channel_id` and keep `slack_workspace_id`, and the same request returns every channel that is set up in that workspace. A list holds 20 items by default. When the response's `next_page` isn't `null`, pass its value as the `page` parameter to fetch more, and stop once it comes back `null`.

An empty result and a failed request point to different problems. If you receive a `404` that has no code in `error.details.error_code`, recheck the IDs you sent and confirm that the `anthropic-beta` header is present and correct.